The `draft-offer` skill, part of Anthropic's HR plugin in the `anthropics/knowledge-work-plugins` repository, names four situations in which it should be used. The first is when a candidate is ready for an offer. The second is assembling a total compensation package made up of base, equity and signing bonus. The third is writing the text of the offer letter itself, and the fourth is preparing negotiation guidance for the hiring manager. These triggers appear in the skill's `description` field.